**Q: I'm new to LlamaIndex. My SubQuestionQueryEngine log prints the sub-answers in a different order than the sub-questions. Can I just match them up line by line?**

Don't match them by position. `SubQuestionQueryEngine` splits a multi-document query into sub-questions, and the Claude Cookbook notebook "SubQuestionQueryEngine" (March 1, 2024, Python, with Claude as the LLM) shows the same mismatch you're seeing. It ran:

```python
response = await sub_question_query_engine.aquery("Compare the investments made by Uber and Lyft")
```

The questions were listed as Uber, Uber, Lyft, Lyft. The answers were logged as `uber_10k`, `lyft_10k`, `uber_10k`, `lyft_10k`, which are the names of the tools over each company's 10-K filing. The bracketed prefix, such as `[lyft_10k] A:`, identifies the tool. Since each tool received two questions, read the answer's content to tell which one it addresses.